Imagine a script that copies a test-split judge explanation into an HTML results page during an eval hillclimb, the round-by-round tuning of a Claude app. The session proposing changes never opened the original file, yet it reads the explanation as soon as it views the page to verify it, and held-out content has leaked. For this reason an extra hillclimb results page, made alongside `report.html`, links test-split files and embeds none of them, even when a script does the building.